The backend lead of a podcast-editing service is an Admin in the Claude Console and plans to connect the company's cloud account to its Anthropic organization over lunch. His own cloud login can deploy code and little else.

His Anthropic role covers only half of the work. Linking a cloud account in the Verification Portal also needs an admin of that cloud account, because someone has to run a short setup in the cloud that grants Anthropic verification access. Who qualifies depends on the provider:

- **AWS:** an account admin.
- **Google Cloud:** a project owner.
- **Microsoft Azure:** a directory admin and a subscription owner.

His service runs on Google Cloud, so he finds the project owner first and agrees on a time. He handles the portal, sends over the commands it shows, and the owner runs them in the project.